**Q: How do I see which tools @Claude can actually get to from a Slack channel?**

There are two ways, and neither needs an admin. The first is to ask Claude Tag, which is @Claude living in your Slack channels, directly from the channel you care about:

```
@Claude what can you access from this channel?
```

The second is to click **Configure** in the footer of any Claude reply. Run the check from the channel where you plan to work, such as your on-call channel if you are setting up Anthropic's On-Call Kit, because what Claude can reach is decided by which channel you're in.